Getting the Zoom Video SDK running on a particular platform is illustrated by several official Zoom samples, per the list in the Zoom plugin of Anthropic's knowledge-work-plugins repository. Electron developers have `videosdk-electron-sample`. Those working in Vue or Nuxt have the quickstart `videosdk-vue-nuxt-quickstart`, and Next.js integration is shown in `videosdk-nextjs-quickstart`. Zoom also publishes a workshop project for the Video SDK, named `videosdk-workshop`.